**Q: Claude opened a pull request for me, and now I'm going back and forth tagging it on every comment and every broken check. It's getting tedious. Can it just see the thing through?**

Yes. For PRs that Claude opened, you can let Claude babysit the PR to merge. The basic fix loop, which runs through the claude-code-action, has someone tag `@claude` on a review comment so that Claude addresses it and pushes a fix. Teams wrap that loop in a custom slash command. The command sweeps the PR's unresolved review comments and failing checks, addresses them, and pushes the fixes. It continues until the PR is green and waiting only on code owner approval, which still has to come from a person.